While testing an integration, security researcher Dana finds a flaw in a Model Context Protocol (MCP) repository that an attacker could abuse. She has heard that security issues go to Core Maintainers, so she plans to ping one directly.

The order matters. In the MCP project, a vulnerability is reported through a private advisory first, following the project's Reporting a vulnerability process. That is Dana's step.

The path she heard about is the maintainer-internal escalation, and it applies once a report exists. At that point a security issue escalates first to a Core Maintainer, one of the project-wide technical leaders, and second to a Lead Maintainer, the holder of the founding role. The response time is immediate. Dana files the private advisory, and the maintainers use their internal path from there.